Genealogy hobbyists spend days in a single chat, piecing together a family tree with an assistant built on Claude Opus 5.6. The developer intends to flip every open chat to Claude Fable 5.2 overnight and watch the error logs for trouble.

The logs won't reveal this particular loss. Thinking blocks carry the model's reasoning from earlier turns, and Claude Fable 5.2 can't read the ones that Claude Opus 5.6 wrote. The API drops them and returns no error, so the chats continue without that reasoning.

A safer rollout lets any conversation that needs its earlier reasoning finish on `claude-opus-5-6` and starts new conversations on `claude-fable-5-2`. The opposite direction is different: if a conversation has to move from Claude Fable 5.2 to Claude Opus 5.6, the reasoning is kept.